Where does the key that renews the proxy's server certificate live in a Kubernetes deployment of a Claude Enterprise MCP tunnel? If the deployment got its certificates with a setup token, or you supplied your own certificate authority (CA) through the **Your own CA** option, the CA key is stored in the Secret named `mcp-tunnel`. Leave that Secret in place. The **Your own server certificate** option works differently: it runs no renewal job, and you renew the certificate yourself before it expires.